The effort parameter controls thinking depth on Claude Fable 5.2, and the model supports all five of its levels: `low`, `medium`, `high`, `xhigh`, and `max`. When a request doesn't set a level, the API uses `high`. That default is also the recommended place to begin, because most of the gain in capability on Claude Fable 5.2 is already present at `high`.